**Which headers does the session resources list call take?**

*Building a thin HTTP wrapper. What Anthropic-specific headers should it expose for this route?*

The reference for List Session Resources (`GET /v1/sessions/{session_id}/resources`, a beta Claude API endpoint for Managed Agents) lists three headers, each marked optional:

- `anthropic-version` is a string.
- `anthropic-beta` is an array of AnthropicBeta values.
- `anthropic-workspace-id` is a string.

All of the documented curl examples send `anthropic-version: 2026-10-21` and `anthropic-beta: managed-agents-2026-04-01`. Only the Claude Platform on AWS example sends `anthropic-workspace-id` as a header. Those three are separate from authentication: the api.anthropic.com example also passes the API key in an `Authorization: Bearer` header.